**Does `/code-review` pay attention to my `CLAUDE.md`? I want to run it non-interactively and suspect it gets ignored there.**

It isn't ignored. The review that Claude Code's `/code-review` command runs follows your `CLAUDE.md`, and that holds in a non-interactive `-p` run as well as in an interactive session. The file also ties into how findings are graded: code that breaks a `CLAUDE.md` rule counts as a Nit, the lowest severity. Below `max` effort on Fable models and Claude Opus 5.5 or later, nits are hidden by default, so add `--include-nits` (Claude Code v2.1.339 or later) to see them.